`message.RawJSON()` returns the whole Claude API response as a raw JSON string in the Anthropic Go SDK. Here `message` is a response struct, the kind that `client.Messages.New()` produces. The method covers the entire response, whereas `Raw()`, as in `message.JSON.ID.Raw()`, covers a single property. It is one of the ways to reach undocumented response properties.

```go
body := message.RawJSON()
fmt.Println(body)
```